A payroll software company has a security analyst who reviews the organization's Claude settings every quarter. She needs to record her sign-offs herself, and the engineering lead's first idea is to promote her to Owner for a week.

That promotion is unnecessary. On the Security posture page in claude.ai, a custom role can let a member attest without making that member an Owner. A member's role determines three things: whether the member can see the page, attest on it, or turn it off and on. The lead can give the analyst a custom role with **Can manage** in the **Security posture** row, which permits attesting but not turning the page off. Her role type on the Members page must be **Custom**.

One condition comes before any role: Security posture must be available to the organization. If it is not, no role gives access to the page.